**`@zoom/videosdk` version `1.11.0-zfg`**

`1.11.0-zfg` is the version of `@zoom/videosdk` specific to Zoom For Government (ZFG). Installing it is the first of two options that the Zoom plugin's framework-integrations guide gives for running the Zoom Video SDK with ZFG. With this package in the dependencies, the client is initialized with `'en-US'` and `'Global'`. A separate SDK key from marketplace.zoomgov.com is also required.

```json
{
  "dependencies": {
    "@zoom/videosdk": "1.11.0-zfg"
  }
}
```

```javascript
client.init('en-US', 'Global');
```